**Q: Looking for web fetch under `server_tools` in the Claude Models API response and can't find it. What does this capability actually cover?**

It covers two tools only, web search and code execution. Other server tools, web fetch included, aren't reported there. The three flags read as follows:

- `server_tools.web_search.supported` is `true` when the model accepts at least one version of the web search tool.
- `server_tools.code_execution.supported` is `true` when the model accepts at least one version of the code execution tool.
- `server_tools.supported` is `true` when the model accepts at least one of those two tools.

"At least one version" doesn't mean every version. Your organization's settings matter too: a request using a supported tool can still fail, for example when an administrator has disabled web search.